Half of the 340-residue taldefgrobep alfa chain is an antibody constant region, and the free surface of an obligate-oligomer subunit, such as a designed nanoparticle component, is an assembly interface. Neither is size-matched to the reference panel used for judging miniprotein designs, and the same holds for the complete heavy and light chains of atezolizumab and durvalumab. For that reason none of them contributes to any reference range in the Binder Gauntlet back-tests (`binder-gauntlet/backtests.md`), although the page allows that reviewers may still want them for context.